**`ANTHROPIC_BASE_URL` proxies and unsupported tool content**

A third-party proxy set through `ANTHROPIC_BASE_URL` that translates another provider's tool calls is the typical way unsupported tool content gets into a Claude Code session file. More generally, it arrives whenever something other than the Anthropic API answered in the API's format. Claude Code (v2.1.246 or later) removes such content only when the session connects directly to the Anthropic API. A session that runs through a proxy, or on another provider, gets its saved history loaded as it is.